**Q: If our drawing and our ERP disagree on a part's revision, I assume the `supplier-quote-request` skill in Claude for Manufacturing warns me and carries on with the newer one. Right?**

No. In Step 2 of its workflow, this skill in Anthropic's plugin tells Claude to pull the drawing and specification and verify the revision against the ERP item master. A mismatch is "a hard stop, not a warning."

Claude is told to take the revision from the drawing's title block rather than from the filename. It then reports both revisions, each with its source, and does not pick one. The skill's reasoning is that a revision conflict is a controlled-document question with an owner, so it is not Claude's to resolve.